Hana, a technical writer at a museum, has a long style guide and a few placeholder pages that have no text yet. She wants all of them stored through Terraform and wonders whether the long one will fit and whether a blank one is allowed.

In the Anthropic Terraform provider, the `anthropic_beta_memory` resource stores a text document in a memory store, and its `content` argument holds that document as UTF-8 text. The limit is 100 kB, which means 102,400 bytes, so Hana should measure the style guide in bytes and keep it at or under that figure. A blank page is allowed: passing `""` creates an empty memory.

```terraform
resource "anthropic_beta_memory" "example_beta_memory" {
  memory_store_id = anthropic_beta_memory_store.example_beta_memory_store.id
  content         = ""
  path            = "/projects/foo/notes.md"
}
```